**If I adopt assistant-ui or CopilotKit, am I handing the agent logic over to that framework?**

Not in Anthropic's chat-framework quickstarts for Claude Managed Agents (beta). Each app has two halves. On the server, a managed session, meaning a running agent instance inside an environment, runs the agent loop, holds the transcript, executes tools in a sandbox and streams events. The chat framework sits on the front end, where it draws the chat surface and renders the events that the session streams. The same division holds in all three apps, whether the framework is Vercel's Chat SDK, assistant-ui or CopilotKit with AG-UI.